A developer improving a Claude-powered invoice line-item extractor maintains a spreadsheet by hand. Each row is a test case, each column a tuning round, and she averages repeated runs herself to spot cases that got worse.

The `/claude-api hillclimb` workflow, which changes an app and reruns a fixed eval over several rounds, yields that table as `trajectory/scores.tsv` inside the working directory, by default `.claude/hillclimb/<flow>/`. The file holds the per-case mean of the primary metric, with one column per round. It is derived by the report builder, in either its full or lite form, so she doesn't write it herself. Reading across the round columns for one invoice case shows how its mean score moved from round to round.